A records clerk has received a file from a teammate containing a ready-made procedure for naming scanned documents. He also wants to write down his own routine for summarizing meeting minutes so Claude follows it every time.

Both are skills in Claude Desktop for Claude for Government: instructions Claude loads when a task matches. He can add them only if his administrators let members create skills. If they do, he goes to **Plugins > Skills** and clicks **Add**. Selecting **Upload plugin** brings in the teammate's skill file, and **Create a plugin** lets him write the minutes routine himself. Another route is to ask Claude, while working through a set of minutes, to save that workflow as a skill. On Claude Desktop versions earlier than 19.39161.0, the options read **Upload skill** and **Create a skill**.